Being able to list a generated skill's files does not make them verifiable. In the Model Context Protocol Skills Extension (SEP-2640, Final, created 2026-04-23), some skills have no file manifest in their entry, so a call to `resources/directory/read` is how their files are found at all. Their standing stays the same after the call: there is no content integrity, no way to bind an approval to the content, and the host MAY refuse to load them. Such skills are identified by `"resources": "dynamic"`.